In a home-renovation planner, one agent delegates plumbing, wiring and flooring estimates to three others. The flooring agent has wandered off pricing marble that the homeowner never wanted, and the developer needs to watch that agent alone and stop it.

Session threads in Claude Managed Agents give that level of control. In a multiagent session, where the session's agent hands work to other agents, each agent works in its own session thread. Four operations are available on threads: you can list, stream, interrupt and archive them. The developer lists the threads to find the flooring agent's, streams it to confirm what it is doing, and interrupts it. A thread that is no longer needed can be archived.